**One settings object per proven Google Cloud project**

For every Google Cloud project whose ownership your organization has proved, the Claude API has a single object describing key and bucket settings for Claude on Google Cloud's Agent Platform. Creating or deleting it is not possible; reading and updating are the available operations. It carries `cmek` for customer-managed encryption keys, `storage` for customer-owned buckets, and `project_number` for the project's number in decimal. This beta object reports the type `google_managed_project_data_controls` and is named `BetaGoogleManagedProjectDataControls`.